`middle_click`, `double_click` and `triple_click` belong to the browser toolset of Anthropic's beta Messages API. `middle_click` performs a middle-click, `double_click` performs a double left-click, and `triple_click` performs a triple left-click, which typically selects a line or paragraph. Each of the three acts at a viewport coordinate or on an element by reference, and each block carries `toolset_name: "browser"`.